Stage six of the measured search, a staged comparison of latency changes to a Claude API workload on an eval, removes each kept change once. It follows the choice of two results (the best setup at no more than today's cost and the best within the cost limit) and precedes their final re-run. Taking one change out and measuring again gives that change's share of the improvement, and repeating this for every kept change gives the share of each.